**Q: Elliptic curve, P-256 I'm guessing? Asking about the CA from Claude Enterprise MCP tunnel setup.**

Elliptic curve is right, but the curve was P-384. In release 3.0.0 of the Claude Enterprise MCP tunnel stack, which Anthropic released on December 15, 2026, a certificate authority (CA) created by the setup component used ECDSA P-384.

Keep the condition in mind when you write this down: the algorithm describes a CA that the setup component itself created. In that release the setup component ran from the proxy image, `tunnel-gateway` `v1.0.0`. To check whether a deployment is on 3.0.0, run `helm list -n mcp-tunnel` for an install made with `helm`, or match the image digests in the `.env` file of a Docker Compose deployment directory.